Reviewing a pull request that upgrades Anthropic's Python library, a platform engineer at a logistics company notices an unfamiliar networking package in the dependency list. She wants to know what it is and why it appeared.

The package is httpx2. In Python SDK 1.0, Anthropic moved the SDK's HTTP layer, the part that sends requests to the API and receives responses, from httpx to httpx2. Anthropic describes httpx2 as a maintained, API-compatible fork of httpx, meaning a separate line of the same library that keeps the same programming interface.

One consequence deserves her attention. If the team relies on httpx-based tracing or mocking tools such as OTel, Sentry or respx, it should call `httpx2.alias_httpx()` at startup. Otherwise those tools stop seeing SDK traffic, and no error reports it.